Three tracing wishes are on the to-do list for a car-rental chat desk built with the Anthropic C# SDK: record content in one client, silence another client, and label the calls of each customer's chat. The developer expected a single settings block for all three.

The SDK has two entry points for OpenTelemetry settings. The `OpenTelemetry` property, set when creating an `AnthropicClient`, holds the content mode or turns spans (records of single operations) off. The `OpenTelemetryRequest` option, applied through `client.WithOptions(...)`, holds a conversation ID.

```csharp
AnthropicClient client = new()
{
    OpenTelemetry = new() { Traces = new() { ContentMode = OpenTelemetryContentMode.Content } },
};

AnthropicClient quietClient = new() { OpenTelemetry = false };

var conversation = client.WithOptions(options => options with
{
    OpenTelemetryRequest = new() { ConversationId = "conv_42" },
});
var message = await conversation.Messages.Create(parameters);
```

`OpenTelemetryContentMode` requires `using Anthropic.Core;`.